# Design note: two measurement points behind Claude directory metrics

The beta metrics for a published Claude directory server come from two places, and the place determines which transports a number covers.

**Anthropic's HTTP connector proxy** supplies tool call totals, error rates and latency.

**The MCP message stream** supplies the **Used a tool** count and the directory rank. It covers the HTTP transport and the legacy WebSocket transport alike.

A server that users reach solely over legacy WebSocket therefore gets a **Used a tool** count and a rank, with no tool call totals, error rates or latency data.

## Two account counts from one stream

Both stream-based metrics count distinct Claude accounts over the last 30 days, but they admit different accounts.

| Account behavior | Directory rank | Used a tool |
| - | - | - |
| Sent a message, never finished authenticating | Counted | Not counted |
| Connected and sent only `initialize` and `tools/list` | Counted | Not counted |
| Made at least one `tools/call` | Counted | Counted |

Directory rank is the server's position among published directory servers, highest first, and any MCP message contributes to it. **Used a tool** is a renamed card restricted to accounts that really invoked a tool, so authors who remember the old card will usually see a much smaller figure.

## Trending

The **Trending** tag goes to servers in the top 10 by recent growth. Growth is measured in the message-based account count that drives the rank, not in the **Used a tool** count.